To drop blocked content from a Claude Code conversation, a user in a Claude Enterprise organization returns to the point where it entered. After an Inference hooks denial by the organization's AI security server, they pick the earliest prompt that introduced the material and choose **Restore conversation** if the question comes up. That prompt lands back in the input field, ready to be changed or cleared. Starting over entirely is done with `/clear`; the command for going back is `/rewind`.